**Reading past the first page of uploaded files**

When more files are stored with the Claude Files API than one list response holds, the remainder is reached page by page. SDK users, for example those calling `client.files.list()` in Python, get page one back and can use the SDK's auto-pagination helpers to continue. To page by hand, take the cursor from the response and send it with the next request. The response field is named `next_page`, and the request parameter that receives it is `page`.